A parser at a chess platform reads the same field from every Claude configuration event to learn which Slack channel it concerns. It works for setting changes but comes up empty whenever a shared configuration is attached or detached.

Claude Tag's Activity Feed events put the agent ID, the `cagt_` identifier of a Slack channel or workspace, in one of two fields:

| Events | Field with the agent ID |
| --- | --- |
| `ccr_agent_created`, `ccr_agent_updated`, `ccr_agent_deleted` | `agent_id` |
| `ccr_agent_proxy_profile_bound`, `ccr_agent_proxy_profile_unbound` | `scope_id` |

The second pair records a Claude Tag Bundle being attached or detached. The parser should choose the field by event type: `scope_id` for those two events, and `agent_id` for creation, update and deletion. Both fields hold the same kind of ID, so the results can be grouped together by channel. The Claude Tag API is in beta and available to Claude Enterprise organizations only.